An endpoint URL in a Claude Desktop deployment configuration is reduced to its host when the Compliance API (`GET /v1/compliance/activities`) logs a change: paths and query strings are never shown, names are lower-case, IP literals are allowed, and the port appears unless it is 443. An edit elsewhere in the URL, such as to a tenant path, therefore shows identical hosts. An empty earlier host means the setting was unset, an empty later host means it was removed, and either can instead mean no host name was recognisable. The fields are `previous_host` and `host` in the `endpoint_changes` entries of `claude_desktop_deployment_configuration_updated`.